**I asked Claude for a flowchart in VS Code and got a block of code. Does the extension just not do diagrams?**

It does. The code you got is probably Mermaid, a text format for diagrams that Claude can use to write flowcharts and other diagrams. The Claude Code VS Code extension can show Mermaid diagrams as drawings in a response, provided two things are true.

First, the **New Look** setting has to be turned on. Second, the extension has to be version 2.1.334 or later. If you're seeing code where you expected a drawing, confirm your extension version, update if it's older than 2.1.334, and turn on **New Look**.